**Q: Is there a plugin I can try that Anthropic itself uses when building Claude Code? How do I get it?**

The feature-dev plugin fits that description. Anthropic's October 9, 2025 announcement of Claude Code plugins called it a multi-agent workflow that the company uses to develop Claude Code, and suggested trying it to see plugins in action. Installing it takes two commands inside Claude Code:

```
/plugin marketplace add anthropics/claude-code
/plugin install feature-dev
```

The first command adds the `anthropics/claude-code` marketplace, a curated collection of plugins. The second installs feature-dev.